**Security approval deferred to the next interactive Claude Code session**

From v2.1.246 onward, Claude Code postpones approval of changed server-managed settings until the next interactive session rather than asking during `claude install` or `claude update`, and both commands use the most recently approved settings in the meantime. A piped install can still end in `Raw mode is not supported` on these versions, though. That happens when the organization's startup configuration waits for the settings fetch, which keeps the approval dialog in both commands. One setting that produces this wait is `forceRemoteSettingsRefresh`.